**The Claude Team plan, as described in 2024**

The Team plan was presented as a new plan in Anthropic's support article on the Consumer Terms of Service update effective May 1, 2024. Its audience was businesses looking to raise their productivity, and Anthropic said that the plan helped them collaborate with Claude. The article mentioned it alongside the news that Claude was available as an iOS app.